**The `YYYY-MM-DD` format in the Zoom REST API**

`YYYY-MM-DD` is the date-only format that some Zoom REST API endpoints use for their parameters, with a year, month and day and no time of day. The API Architecture guide of the partner-built Zoom plugin in anthropics/knowledge-work-plugins names the recordings list as one such endpoint. Its example passes the dates in the `from` and `to` query parameters:

```bash
GET /v2/users/me/recordings?from=2025-01-01&to=2025-01-31
```